A freelance programmer has built a custom video app for a book club network on the Zoom Video SDK. The organizers now want to send readers into small discussion groups, and he is searching for the built-in call that does it.

He won't find one. The Breakout Rooms reference in the Zoom plugin, part of Anthropic's knowledge-work-plugins repository, flags as important that the Video SDK does NOT have native breakout rooms, the Zoom meeting feature that lets hosts split participants into smaller groups. Its platform table marks Video SDK support as "Different". The Video SDK uses a concept called "Subsessions" instead, and that concept requires manual session management. His plan therefore has to be built around Subsessions and include that manual management. Full breakout room support is listed for the Web, iOS, Android, Windows and macOS SDKs.